**Q: I'm new to Claude Managed Agents and want to give my existing agent one more custom tool. Can I just send that tool in the update? And is there a cap?**

Sending only the new tool would drop the others. In the beta Update Agent endpoint (`POST /v1/agents/{agent_id}`), `tools` is a full replacement, so the array must list every tool configuration the agent should have afterward, old and new.

The array accepts three kinds of entries: agent toolset configurations (`BetaManagedAgentsAgentToolset20260401Params`), MCP toolset configurations (`BetaManagedAgentsMCPToolsetParams`) and custom tools (`BetaManagedAgentsCustomToolParams`). The cap is 256 tools, counted across all toolsets.

To remove every tool, send an empty array or null. To leave the tools untouched, omit `tools` from the request body.